Two teams at a regional newspaper group want to connect Claude to their editorial tools. The web team runs everything on Kubernetes. The archive team has a plain Linux server and assumes it must build a cluster first.

No cluster is needed for the archive team. An MCP tunnel for Claude Enterprise has two setup paths. Helm deploys the tunnel on Kubernetes, which suits the web team. Docker Compose deploys it on a Linux host, which suits the archive team's server. Each setup includes testing a tool call, so both teams try a real call as part of installing.

The choice also shapes later upgrades. Helm commands use `values.yaml` and the name `mcp-tunnel` unless the install has another name. Docker Compose commands run in the install's deployment directory. A team using Argo CD or `kubectl apply` follows the Helm instructions wherever its tool has none of its own.